A film company's scheduling tool uses Claude to list the props in each scene. It has always worked under one workspace, and now a second production with its own workspace is starting. The C# developer's draft duplicates all the client setup code just to swap one ID.

The duplication isn't needed. In the Anthropic C# SDK, `WithOptions` derives a copy of an existing client with other headers. Put the second ID in the copy's `anthropic-workspace-id` header through `ExtraHeaders`, then send the request from the copy. Calls on `client` are unaffected.

```csharp
// client is the existing AnthropicClient
var otherWorkspace = client.WithOptions(options => options with
{
    ExtraHeaders = new Dictionary<string, string> { ["anthropic-workspace-id"] = "wrkspc_other" },
});

var message = await otherWorkspace.Messages.Create(new MessageCreateParams
{
    Model = "claude-opus-5-6",
    MaxTokens = 1024,
    Messages = [new UserMessageParam { Content = "List the props: a diner at night, two detectives." }],
});
```